**Wire-byte echo: what to persist**

Wire-byte echo means that an application stores two things untouched and sends them back: the Claude API `messages` array exactly as it was sent, and assistant content exactly as it arrived. Text blocks are not trimmed, and `tool_use.input` keeps the form the API produced. A normalized copy of that input is fine for running the tool, provided the original is what returns to the API. This passes the preserved-thinking check, which matches each thinking block to its prior conversation on models such as Claude Fable 5.2 and Opus 5.5.